**Q: I want my LLM gateway key set for just one project. I'll create `.claude/settings.local.json` myself. Claude Code gitignores that file automatically, right?**

Only in one case. `.claude/settings.local.json` is the right file, since gateway variables in its `env` block apply to a single Claude Code project. But Claude Code adds it to your global gitignore when Claude Code itself saves a setting there. If you create the file by hand, or ask Claude to write it for you, add it to your gitignore yourself, and do that first, so the gateway credential doesn't end up in a commit by accident. Don't substitute the project's `.claude/settings.json`: it is committed and shared with everyone who clones the repository.